**Code review: a cache breakpoint on a tool result, Claude Haiku 4.5 with thinking**

The pull request adds prompt caching to a Claude API support bot on Claude Haiku 4.5 with thinking on. The author marked two cache breakpoints with `cache_control` and commented: "The first breakpoint protects the lookup, so follow-ups read it from cache." The follow-up request has this shape, where each thinking block holds Claude's reasoning:

```text
User:      Where is my order?
Assistant: [thinking 1] [tool_use]
User:      [tool_result, cache breakpoint]
Assistant: [thinking 2] [text]
User:      [text, cache breakpoint]
```

**Reviewer:** That comment is wrong for this model. By default, Claude Haiku 4.5 keeps thinking only for the turn in progress. The last line is ordinary text and not a tool result, so it strips every earlier thinking block. The API then handles the request in this form:

```text
User:      Where is my order?
Assistant: [tool_use]
User:      [tool_result, cache breakpoint]
Assistant: [text]
User:      [text, cache breakpoint]
```

Both blocks are gone: `[thinking 1]`, which led to the tool call, and `[thinking 2]`, which led to the answer. Because `[thinking 1]` sits ahead of the tool result, the cache miss begins there, and the breakpoint on the `tool_result` doesn't prevent it. The tools and system prompt stay cached.

Nothing else leaves the conversation. The tool call, its result and the reply text keep their positions, and processing goes ahead as though the two thinking blocks had never been included.

Please correct the comment, and don't add code that deletes the blocks, since the model decides which ones stay. Moving `cache_control` onto a thinking block isn't an option either, because thinking blocks can't carry it. If we want a different default, thinking block clearing changes it in either direction.